An IT help desk coordinator is naming new support pages and leans toward short labels such as "SSO Setup" and "Import Problems." A teammate says nobody will find them, and she wants to know what a better name looks like.

The `/kb-article` skill in Anthropic's customer-support plugin contrasts four good knowledge base titles with four bad ones. "How to configure SSO with Okta" beats "SSO Setup" because it is specific and includes the tool name customers search for. "Fix: Dashboard shows blank page" beats "Dashboard Issue" because it includes the symptom customers experience. "API rate limits and quotas" beats "API Information" because it contains the specific terms customers search for. "Error: 'Connection refused' when importing data" beats "Import Problems" because it includes the exact error message. She can retitle each page by adding its tool name, symptom, search terms, or error text.